An interior designer hangs up after a long Grain-recorded call with a client about kitchen finishes and now has to write a recap the client can read and approve. The Meeting Memory by Grain plugin for Claude has a component named `follow-up` for this kind of request. Its listing says it drafts sendable work product from Grain meetings, and it names the forms: a follow-up email, client recap, internal update, brief, decision log, evidence pack or ticket. The component is meant for when the user wants to send, post or file something. The designer would ask for a client recap of the call. For her studio colleagues she could ask for an internal update or a decision log drawn from the same meeting.